Annotating scATAC-seq peaks with their nearest genes, using pybedtools or a similar tool, begins with putting the peak coordinates into BED format. A name such as `chr1:1000-2000` is split on ':' to separate the chromosome from the coordinates, which are split on '-' into integer start and end positions. Each peak becomes a row of a pandas DataFrame whose columns are chrom, start, end and peak. The PeakVI reference in the scvi-tools skill of Anthropic's Bio-Research plugin applies this to every peak name in the dataset:

```python
peak_bed = parse_peak_names(adata.var_names)
```

The function performing the conversion is `parse_peak_names`, which the reference defines itself.